**Q: What's the sequence `build-agent` follows, start to finish?**

The `build-agent` skill in Anthropic's Small Business plugin, which turns a repeated manual task into a reusable skill, lays out seven steps for Claude:

1. Watch the task happen, or hear it described.
2. Separate what varies from what stays fixed.
3. Find the approval gates, the points where the owner must say yes before the skill proceeds.
4. Write the skill.
5. Test it on a real case before the owner relies on it.
6. Register it and set the cadence.
7. Share it, with approval.

Testing comes before registration, scheduling and sharing, so the owner sees the new skill run on a real case first.